Seven skills make up the skill set of one Claude marketplace plugin for contract testing. Two generate specs (oas-generator and asyncapi-generator), two parse specs (openapi-parser and asyncapi-parser), one verifies API implementations against OpenAPI specifications (drift-testing), one checks Pact consumer test coverage (pact-coverage), and one acts as the expert assistant for PactFlow and Pact (pactflow). The plugin that bundles them is Swagger Contract Testing.